**What counts as proof that an Anthropic program is live for one of my customers?**

An `active` status on that customer's user profile. On Claude Platform, a user profile is the record that lets Anthropic tell one end customer's traffic apart from the rest of yours. Retrieve the profile, open its `programs` field, and look at the key for the program you care about, such as `cyber`. The program applies when that value is an object and its `status` is `active`.

The other three outcomes don't show the program as applying. An object can carry a `status` of `pending` or `rejected`, and the value can be `null`, which means Anthropic has no status to report for that program. Test for `null` first, then compare `status` with `active`.